Ken, a veteran loan officer, is tidying the list of partners that he keeps in nCino Mortgage. He has one new contact to add and invite, one inactive entry to switch off, and an older one to switch back on, and he would rather ask Claude than click through each record. nCino Mortgage LO MCP, a plugin in the Claude marketplace, lists seven partner tools:

```
ncino_mortgage_create_partner
ncino_mortgage_get_partner
ncino_mortgage_list_partners
ncino_mortgage_update_partner
ncino_mortgage_enable_partner
ncino_mortgage_disable_partner
ncino_mortgage_send_partner_invite
```

Judging by the names, create and `ncino_mortgage_send_partner_invite` fit the new contact, `ncino_mortgage_disable_partner` fits the inactive entry, and `ncino_mortgage_enable_partner` fits the older one. The plugin's listing adds that destructive actions are flagged so that Claude prompts for confirmation before they run.